# Design Note: Why MCP Split Up the Initialization Handshake

**Status.** This note covers the Model Context Protocol (MCP) proposal SEP-2575, "Make MCP Stateless", created 2025-06-18. The proposal is Final and stands as a record of the design as accepted, while authoritative requirements live in the current MCP specification.

**Problem.** The original initialization handshake combined two jobs, protocol negotiation and capability discovery, in one complex interaction.

**Decision.** SEP-2575 "unbundles" that handshake into discrete RPCs that each serve one purpose:

| Concern | Mechanism |
| - | - |
| Discovery | `server/discover`, exclusively |
| Capabilities | Per request, through the `_meta` field or the `subscriptions/listen` RPC |

**Reasoning.** The authors wanted a protocol that is more modular, more flexible and easier to understand. Every component receives one well-defined responsibility, so a client can use just the parts it needs. This follows the "pay as you go" principle, under which simple stateless features come by default and the overhead of stateful, long-lived connections appears only where it is required.

**Rejected alternative.** The authors could have kept one monolithic handshake RPC and given it extra parameters and logic to support a stateless-first model. They turned this down for two reasons. An RPC that does everything is hard to implement, test and evolve, and it obliges even the simplest client to know about the most complex features of the protocol.

**Moved out of scope.** An earlier form of SEP-2575 had `sessions/create` and `sessions/delete` RPCs for a logical session's lifecycle. Session management is now the subject of SEP-2567, which proposes removing sessions entirely and substituting explicit state handles, consistent with the Core Maintainers' sessions-vs-sessionless decision.